# Timeline of One Session with the Zoom Plugin's Linux Video SDK Bot

This walkthrough follows a hypothetical run of the session-join example from the Zoom plugin in the anthropics/knowledge-work-plugins GitHub repository. Each stage names the method of the `BotDelegate` class that handles the Zoom Video SDK event.

**The bot joins.** `onSessionJoin()` runs. It takes an `IZoomVideoSDKSession*` from `video_sdk_obj->getSessionInfo()` and, if that pointer is not null, prints `session->getSessionName()` and `session->getSessionID()`. Next, `session->getMyself()` yields the local user, whose `getUserName()` and `isHost()` values are printed.

**Two people arrive.** `onUserJoin` is handed an `IZoomVideoSDKUserHelper*` and an `IVideoSDKVector<IZoomVideoSDKUser*>* userList`. A null list ends the method immediately. Otherwise it counts with `userList->GetCount()`, walks from index 0 with `userList->GetItem(i)`, skips null entries and prints each name from `getUserName()`.

**Roles and names shift.** A new host triggers `onUserHostChanged(IZoomVideoSDKUserHelper*, IZoomVideoSDKUser*)`, which prints that host's name. A manager change triggers `onUserManagerChanged(IZoomVideoSDKUser*)`, which prints the name along with `isManager()`. A rename triggers `onUserNameChanged(IZoomVideoSDKUser*)`, which prints the new name. All three check the user pointer for null before using it.

**Someone departs.** `onUserLeave` takes the same two arguments as `onUserJoin` and repeats the same loop, reporting how many users left and who they were.

**The bot leaves.** `onSessionLeave()` logs the event and flips the `std::atomic<bool>` member that `isRunning()` returns:

```cpp
void BotDelegate::onSessionLeave() {
    printf("[EVENT] Session left\n");
    running_ = false;
}
```

In main.cpp, a GLib timeout callback checks `isRunning()` and quits the main loop once it returns false.